`call_tool` and `approved_by_user` are the two functions that a developer writes for the Python reference custom tool loop in Claude Managed Agents. The first executes a custom tool and the second gets the user's approval answer. In this loop both are `async`, each taking the call's name and input:

```python
approved = await approved_by_user(call.name, call.input)
text = await call_tool(call.name, call.input)
```